**Continuing a turn with non-error hook feedback in the TypeScript Claude Agent SDK**

A hook that fires on Stop or SubagentStop may want to pass along feedback and keep the turn going without raising an error. Release 0.3.163 of the Claude Agent SDK for TypeScript enabled this for those two hook events. The hook places its feedback inside `hookSpecificOutput`, under the field named `additionalContext`.